Sharing a Zoom whiteboard with new users or with team chat channels is treated as adding collaborators, and no unsuffixed scope is listed for it or for the other collaborator operations. The Zoom plugin in Anthropic's knowledge-work-plugins repository gives these four granular OAuth scopes in its reference, all ending in `:admin`:

| Task | Scope |
|---|---|
| Share to new users or team chat channels | `whiteboard:write:collaborator:admin` |
| Update collaborators | `whiteboard:update:collaborator:admin` |
| Get collaborators | `whiteboard:read:list_collaborators:admin` |
| Remove a collaborator | `whiteboard:delete:collaborator:admin` |